**Punctuation as a clue: hyphens, underscores, `@` and colons in Claude requests on Google Cloud**

Claude is available through a Google Cloud project as Claude Models on Google Cloud (Anthropic managed) and as Claude Models on Google Cloud (Google managed). Several differences between their requests come down to a single character, so the characters are worth learning.

*Hyphen or underscore.* Both offerings expect an API version. Spelled with a hyphen, `anthropic-version` is a header, and it belongs to the Anthropic managed offering, whose request format matches the Claude API. Spelled with an underscore, `anthropic_version` is a field in the request body, and it belongs to the Google managed offering.

*Hyphen or `@`.* For models earlier than Claude 4.6, the character before the snapshot date changes. Anthropic managed keeps the Claude API ID, as in `claude-haiku-4-5-20251001`. Google managed replaces that last hyphen with `@`, which gives `claude-haiku-4-5@20251001`. Claude 4.6 and later models use their Claude API IDs on both offerings, so this clue applies only to the older models.

*Slashes around the model.* When the model ID sits inside a path such as `.../publishers/anthropic/models/{model}`, the request is for Google managed, which takes the model from the URL. Anthropic managed takes `model` from the request body.

*A colon at the end.* Google managed URLs finish with `:rawPredict` or `:streamRawPredict`, and the second is a separate endpoint for streaming. Anthropic managed turns streaming on through the body, with `"stream": true`.

| Marker | Offering |
| --- | --- |
| `anthropic-version` header | Anthropic managed |
| `anthropic_version` in the body | Google managed |
| `claude-haiku-4-5@20251001` | Google managed |
| `"stream": true` in the body | Anthropic managed |
| `:streamRawPredict` | Google managed |